**I figured any key of ours could fetch Access Transparency records. What are the actual prerequisites?**

There are two. First, your organization's Compliance API has to be on, because Access Transparency delivers its records of Anthropic staff viewing your data as `anthropic_access` events in the Compliance API Activity Feed. Second, the key must be able to read that feed. Create either a Compliance Access Key or an Admin API key that can read the Activity Feed, then use it to read the events.

Claude Platform on AWS differs on the second point only. It uses no Compliance API key, and each request is signed with your AWS credentials. The Compliance API still needs to be on there.